**Q: What happens if I make a typo in the per-plugin list of a Claude Desktop on 3P marketplace entry? I'd guess the line is simply skipped.**

That depends on which part you misspell. In a `"by_plugin"` entry (Claude Desktop 20.3155.0 or later), `plugins` maps each plugin name to a level:

```json
"plugins": {
  "deploy-guard": "requird",
  "old-reprots": "not_available",
  "*": "available"
}
```

A level that Claude Desktop can't read hides the plugin, so `deploy-guard` disappears here. A misspelled name makes the level have no effect, and the real plugin gets the level of `"*"`, the key for every unnamed plugin. So `old-reports` stays available when you meant to hide it. To find misspelled names, click **Validate** in the marketplace's entry in the in-app configuration window.